# Giving an Agent SDK session a new title (TypeScript)

An application that wants a past session to carry a readable name needs two things: the UUID that identifies the session and a title that is non-empty after whitespace is trimmed, so a string made only of spaces does not qualify. The new name is stored as an appended custom-title entry. In `@anthropic-ai/claude-agent-sdk`, the TypeScript Agent SDK, the function for this job is `renameSession()`, which returns `Promise<void>` and accepts an optional `SessionMutationOptions` object as its third argument.

```typescript
import { listSessions, renameSession } from "@anthropic-ai/claude-agent-sdk";

const [latest] = await listSessions({ dir: "/path/to/project", limit: 1 });

if (latest) {
  await renameSession(latest.sessionId, "Checkout refactor");
}
```